When is it safe to hand a Kubernetes deployment of self-hosted Claude Managed Agents back to its deployment tool after a database swap? Wait until all components run again and the tool's source agrees with what you deployed. Until then, the tool could undo your changes or restart something that you stopped for the swap. This is why the swap begins, on deployments managed by Argo CD or a similar tool, with switching off automated sync and leaving it off through the restore.